**When I ask Claude in the chat to calculate something and it runs code, which MCP concept am I watching?**

You are watching tools at work. In the Model Context Protocol (MCP), tools are functions under the model's control. When you ask Claude to perform a calculation or execute code in Claude's official chat interface, Claude automatically decides to use an available tool, such as JavaScript execution, to provide an accurate result. You wrote the request, but the decision to call the tool came from Claude, and Claude uses what the tool returns. That makes it different from a resource, which the app fetches, and from a prompt, which is a predefined workflow that you start yourself.